# Developer questions about Claude Desktop's October 2026 releases

*How do I get a Cowork design into my codebase?*
Claude Desktop v3.1623.0 (2026-10-20) added Hand off to Claude Code to the menu under a design's name in Cowork. Choosing it launches Claude Code with a prompt for building the design in your codebase, or hands you the prompt to paste yourself.

*Why won't a local Code session start on my computer?*
If claude.ai admin settings apply to you, v3.1623.0 made the computer's own Claude Code managed settings count as well, as a breaking change. Two causes are possible. The setting `disableDesktopLocalSessions` may be on, which blocks starting and resuming but lets running sessions continue; from that release the text "true" turned it on just as the boolean does. Alternatively, a managed-settings file may be failing to load, which blocks local sessions until it is repaired.

*Was my saved SSH password deleted?*
No. Under the same condition and release, `disableSshSavedPasswords` in the computer's managed settings began to apply. Passwords saved earlier were kept, but the app no longer offered or used them.

*Why does the GitHub connector ask every time Claude edits an issue?*
In third-party deployments, v3.6556.1 (2026-10-22) made the built-in GitHub connector ask before each call of `issue_write`, `sub_issue_write`, `pull_request_review_write` and `add_reply_to_pull_request_comment`, plus five write tools that `toolsets` can enable. In that release `toolPolicy`, the setting that allows or blocks tools, could still allow them through an exact key or `"*"`. A later release withdrew that option for `pull_request_review_write`.

*Can `toolPolicy` silence the prompt for `actions_run_trigger`?*
It cannot. Version 3.6556.1 made that tool ask before every call whatever the policy says, and blocking the tool remained possible.